Lena, a contractor with both a work and a hobby GitHub account, isn't sure which account's personal access token she handed to Claude Code. Her client's administrator offers to look it up, hoping to compare a hash of the token.

The hash won't help. In the Claude Compliance API feed (`GET /v1/compliance/activities`), the `github_token_import` activity, which records an attempt to import a personal GitHub access token for Claude Code, has a `token_fingerprint_sha256` field in its schema, but that field is not populated. Two other optional fields serve better. `github_username` is the GitHub username that the imported token authenticates as, when known. `granted_scopes` is a string, not an array, giving the scopes granted to the token, when available. If `github_username` is filled in, it tells Lena which account she used, though either field may be missing or null.